**Watching `.envrc` and `.env` in Claude Code**

To have Claude Code monitor `.envrc` and `.env` in the working directory, list both exact names separated by a pipe: `".envrc|.env"`. Each piece is taken as a literal filename, so an attempt to cover several files with the regex `^\.env` only registers a file bearing that odd name. The string has a second use at event time, when it's compared with the changed file's basename under the standard matcher rules to pick the hook groups that run. The setting with this double duty is the `matcher` of the `FileChanged` hook event.